**Q: Does Claude's text editor tool have a per-edit fee, or is it just tokens?**

It is just tokens. The text editor tool on the Claude API is billed like other tools: you pay the normal input and output token prices of whichever Claude model handles the request. The tool does add input tokens beyond your base tokens, and the amount depends on the model generation. With `text_editor_20250728`, expect 974 additional input tokens on Claude 4.7 and later models and on Claude Mythos Preview. On Claude 4.6 and earlier models, the same tool version adds 745 input tokens. Moving a file-editing agent from Claude Opus 4.6 to Claude Opus 4.7 therefore raises that overhead from 745 to 974 tokens.